Rally's MCP server is listed as a plugin in the Claude marketplace under the name rally-mcp. It connects Rally to an agentic recruitment workflow. The listing says it is designed for research teams who want to accelerate three kinds of work, namely synthesis, recruiting and study planning, and who want to do that work without leaving their AI environment.